# Compatibility matrix: request features against programmatic tool calling

The Claude API lets a custom tool be invoked directly by the model or from code that the model writes. The second mode, programmatic tool calling, requires the code execution tool at `code_execution_20260120` or later and a supporting model such as `claude-sonnet-5-6`. Claude Haiku 4.5 accepts those tool versions without supporting the feature. A tool's `allowed_callers` list decides the mode: `"direct"` for the first, a code execution version for the second.

| Request feature | With programmatic calling |
| --- | --- |
| `strict: true` on the tool (structured outputs) | Not supported |
| `disable_parallel_tool_use: true` | Not supported |
| Forcing a call from code through `tool_choice` | Not possible |
| `tool_choice` naming a tool that lacks `"direct"` | HTTP 400 `invalid_request_error` |
| Recursive `$ref` in `input_schema` | `400 invalid_request_error`, message contains `Circular $ref detected` |

**Reading the `tool_choice` rows.** Any tool that `tool_choice` names must be callable directly. A definition with this setting cannot be named there:

```json
"allowed_callers": ["code_execution_20260120"]
```

Two repairs exist. Adding `"direct"` to the list makes the `tool_choice` valid:

```json
"allowed_callers": ["direct", "code_execution_20260120"]
```

Alternatively, the tool is taken out of `tool_choice`, and Claude is left to call it from code.

**Reading the `$ref` row.** The restriction concerns reference cycles, such as a schema that refers to itself. Such a schema is valid for direct tool calling. The rejection is triggered by the combination of the cycle and a code execution version in that same tool's `allowed_callers`.